A backend developer at a logistics firm needs a service for creating and updating user accounts. Her draft request to her AI coding tool is one long paragraph in which field names, error rules, routes and the overall purpose are all tangled together, and she wonders how to reorganize it before sending.

Anthropic's article "How to scale agentic coding across your engineering organization" covers this case. Agentic coding tools are assistants, such as Claude Code, that understand broader context and handle multi-step tasks. The article advises stating the high-level goal first and adding implementation details afterward. She would open with the goal:

```
Build a REST API for user management
```

Below that line she would list the specific endpoints and requirements. According to Anthropic, this order works better than mixing everything together.